Prompt caching on the Claude API makes large prompts practical in two ways. Entire documents, such as books, papers, documentation and podcast transcripts, can be embedded so that users ask questions of them, and complete long-form material including images fits in the prompt without increasing response latency. Extensive lists of instructions, procedures and examples can be included too. Where developers often supply one or two examples, 20+ diverse examples of high-quality answers can give even better performance.